**Three slightly higher scores in a row**

Three rounds that each score a little above the last can still amount to no measurable gain. The test is whether the intervals around those point estimates overlap, and if they do, the movement has stayed within noise. Another content edit to the Claude-powered app is the wrong response here. `/claude-api hillclimb` instead sorts the failures that remain by root cause, because the overlapping intervals signal a likely plateau.